**Q: Got "Output blocked by content filtering policy" in Claude. Is that a real error message, and who explains it?**

Yes, "Output blocked by content filtering policy" is an error that Claude users can receive, and Anthropic has an article about it. Look in the Anthropic Privacy Center at privacy.claude.com, under the Consumers collection, which is the one for Claude Free, Pro and Max plans. The title is "Why am I receiving an 'Output blocked by content filtering policy' error?". It is one of that collection's 28 articles and includes the error text word for word, which makes it easy to spot in the list.